**My triage bot should only read and comment on issues, but the GitHub server offers loads more. Must I disable the extras individually?**

Invert it instead. In Claude Managed Agents (beta), the `mcp_toolset` entry controls which tools of a Model Context Protocol (MCP) server are on. Set `default_config.enabled` to `false`, then switch on the few you want in `configs`:

```json
{
  "type": "mcp_toolset",
  "mcp_server_name": "github",
  "default_config": { "enabled": false },
  "configs": [
    { "name": "get_issue", "enabled": true },
    { "name": "list_issues", "enabled": true },
    { "name": "add_issue_comment", "enabled": true }
  ]
}
```

This allowlist fits an agent that needs a handful of tools from a large set. It has a second use as well: tools that the server operator adds stay off until you review and enable them.